**Working with workflow runs from Claude**

Creating, fetching, deleting and assigning a workflow run each have a matching tool name: `createWorkflowRun`, `getWorkflowRun`, `deleteWorkflowRun` and `assignWorkflowRun`. Listing is covered by three further names, `listWorkflows`, `listWorkflowRuns` and `listWorkflowRunAssignees`. Together they form the workflow and run portion of the tools published for the Process Street integration on the Claude marketplace, whose description also mentions inspecting run history and triggering new runs.